The memo that the ip-legal clearance skill (Anthropic's claude-for-legal repository) produces is titled "Trademark Clearance — First Pass (NOT AN OPINION)". Above the title goes the work-product header taken from `## Outputs` in `~/.claude/plugins/config/claude-for-legal/ip-legal/CLAUDE.md`. The memo opens with a disclaimer that a "no obvious conflicts" result does not mean the mark is clear, then gives a triage result with a one-sentence reason:

```markdown
[WORK-PRODUCT HEADER]

# Trademark Clearance — First Pass (NOT AN OPINION)

**Triage result:** [GREEN / YELLOW / RED — one sentence why]
```

In the full template, the disclaimer paragraph sits between the title and the triage result line.